**Why message 41 cost more than message 40**

Homeowners using a renovation-tracking app keep one running conversation per project with Claude Haiku 5.5. The app reuses the history through prompt caching, which stores already processed parts of a prompt for later requests. One morning, a request costs noticeably more than the one before it, even though nearly all of it came from cache.

Message 40 had a 99,000-token prompt. Message 41 had 101,500 tokens, 95,000 of them a cache hit. On Claude Haiku 5.5, a request whose prompt is over 100,000 tokens pays the higher prices, and having part of the prompt served from cache does not change that.

The developer also wonders whether the first 40 messages will be recharged. They will not. The Claude API prices each request on its own, so earlier requests keep the prices they were billed at.